**`updated_fields` on Claude Code profile updates**

`updated_fields` is an optional array of strings on the `org_claude_code_managed_settings_profile_updated` activity, which the Claude API's `GET /v1/compliance/activities` endpoint returns when a Claude Code managed-settings profile is updated. It lists the fields that the update carried: `"name"`, `"settings"`, or both. The array reflects what the request wrote and is not a diff of values, so a field that was written with the value it already had still appears.

```json
"updated_fields": ["name", "settings"]
```